Before treating a fix as unsuccessful, allow for a short delay. If directory sync (SCIM) was turned on two minutes ago and the `directory_sync_enabled` control still has a `current_value` of `Off`, the cause might be timing, because changes from the last few minutes might not show yet. The response is not an old stored copy, since all controls are evaluated anew whenever the call is made. This is how the Compliance API's Security posture endpoint, `GET /v1/compliance/organizations/{organization_id}/security_posture`, behaves.